# Worked example: a monthly token allowance in a third-party Claude Desktop deployment

An administrator runs Claude Desktop as a third-party (3P) deployment and wants each user's token count to begin again with every new month. Claude Desktop v20.24353.0 (2027-01-05) added a setting for this, `inferenceTokenWindowPeriod`. With the value `monthly`, each user's count restarts on the first day of the calendar month, measured in UTC.

The setting does not work alone, so the administrator prepares three values:

| Setting | Value |
|---|---|
| `inferenceTokenWindowPeriod` | `monthly` |
| `inferenceMaxTokensPerWindow` | the limit the organization chooses |
| `inferenceTokenWindowHours` | `720`, for older versions |

The release attached two cautions. Linux devices had to be updated before any new setting was deployed. This setting was also not yet to be placed in a Claude apps gateway's configuration, because the gateway then failed to start.

To size the limit, the administrator considers two features from the same release that consume tokens. Research, added to the + menu in the Claude tab where web search or a remote connector is available, has Claude write a report with sources. A single report can take dozens of model requests, and they count toward the organization's token limit. Memory in the Claude tab also changed: after answering, Claude rereads the conversation to save things mentioned in passing, which spends more of the organization's tokens. Adding `mcp__memory` to `disabledBuiltinTools` turns memory off there.

Finally, the administrator gives people somewhere to go when they run out. The release added `usageLimitRequestUrl`, a link to the organization's own page where users at a limit can request more. Deployments without the Enterprise Admin Console also gained `organizationHelpContact`, naming the person or team to ask for help. Neither belongs in a device profile until all devices are updated.